**When cloud code can't reach a site**

An analysis in Claude Science that needs a website can get to it from the cloud if your plugins or settings permit that site. Granting access takes three steps in Claude: add the site, give it a few minutes, and open a new chat. Team and Enterprise members request the addition from their admin, while other users make it themselves under Settings > Capabilities.